To give one member of a USD-billed Claude Enterprise organization a $750.00 spend limit, send the string `"75000"`, since the Spend Limits API expresses amounts as strings in minor units of the billing currency (cents, for USD). In Python, that value goes into `amount` next to a `scope` of type `"user"`, and the method that writes the override is the beta `client.beta.organization.spend_limits.set`:

```python
client = anthropic.Anthropic()

override = client.beta.organization.spend_limits.set(
    scope={"type": "user", "user_id": "user_01AbCdEfGh"},
    amount="75000",
)
```

Only Claude Enterprise organizations can make this call, using an Enterprise Admin API key scoped with `write:spend_limits`.